**Q: Our application calls the Claude API under our Business Associate Agreement (BAA), and we want it on Claude Fable 5. What setup do we need, and can our developers run Claude Code on the same organization?**

Use a HIPAA-ready API organization. It operates with standard retention, so your applications can reach Covered Models (the models that require 30-day retention), including Claude Fable 5, in a configuration that the BAA covers. If you don't have one, contact your Anthropic account team to set it up.

Claude Code is a separate matter. It isn't an Eligible Service, meaning a configuration covered by the BAA, on a HIPAA-ready API organization. Your developers' Claude Code use on that organization falls outside the agreement even though the API workloads are inside it.